**Claude Cowork in Finance Work: What Anthropic's Webinar Demonstrates**

Anthropic's on-demand webinar "How finance teams use Claude Cowork" is about putting Claude to work on the finance tasks that consume a team's close and its quarter. It looks at two kinds of teams. FP&A teams handle financial planning and analysis, while controllership teams are responsible for the accounting records. The webinar shows both using Claude Cowork in four areas: forecasting, variance, close and consolidations. Anthropic's own finance team is among the teams whose use is shown.

Part of the session is a hands-on demo in which Claude Cowork works through what Anthropic calls "real finance artifacts." Four are named:

1. Rolling forecast updates, meaning refreshes of a forecast that is carried forward as periods pass.
2. Variance commentary, the written explanation of why results differ from what was planned.
3. Flux analysis, the examination of how balances changed from one period to another.
4. Board-packet assembly, the gathering of materials for a company's board.

The webinar also sets out Anthropic's view of where Claude Cowork belongs in a finance workflow. In that view, Cowork takes on the first-pass narrative, which is the initial draft of written explanation, along with the supporting schedules, the detailed tables behind reported figures. Anthropic gives the purpose in these words: "so your team's time goes to the judgment calls that actually need a human." The division it describes therefore gives early drafting and backup schedules to Cowork and leaves those judgment calls with the people on the finance team.